**I teach an intro programming course and like giving students some history. How does Anthropic's 2026 Agentic Coding Trends Report fit AI coding into the story of programming languages?**

It treats AI coding as the latest step in a long series of abstractions. The 2026 Agentic Coding Trends Report traces the line from machine code to assembly to C to modern high-level languages, and says each abstraction layer reduced the gap between human thought and machine execution. The most recent step, in Anthropic's telling, was human/machine conversation. The report ranks the current change in how people interact with computers as one of the most significant since the graphical user interface.